**How long does moving a personal Claude account to an organization take? And will I need a new login?**

A migration into a Team or Enterprise organization usually takes a few minutes, and you keep using the same email address. When the move is done, you're signed out on all your devices, so expect to sign in again on each one. Your chat list may look thin at first, because it can take a little while to fill in after a migration. If you need a particular conversation in the meantime, search for it by chat title, which works right away.